A staff engineer has a list of constructs in her Python code that need care when moved to TypeScript. Every entry looks plausible, and she doubts that a second, hostile reading would add anything.

The Step 1 skeptic round in Run 1 of the Claude Code Migration Kit (toml 0.10.2, 2026-06-10) shows what such a reading found. The skeptic reviewers confirmed 20/20 inventory rows, yet they found 7 evidence-quality defects. Some were off-by-one citations. One row claimed that Python and JS "misbehave identically" in a case where Python raises TypeError and JS silently no-ops. The round also surfaced one construct that TypeScript cannot express, a dynamically created sentinel class, as UNKNOWN. That led to amendment A1 of the rulebook, the migration's set of translation rules, which handles the construct with a Symbol brand.